Beekeepers in a honey co-op check their hives about every other week, and each visit adds notes to a long-running agent session. To stop files from vanishing, the developer scheduled a job that sends a meaningless message to every session every few days.

A setting replaces that job. In self-hosted Claude Managed Agents on Docker Compose, an idle session with no tool call waiting has its `/workspace` volume removed 7 days after its last turn. `CMA_SANDBOX_WORKSPACE_KEEP` in `.env` sets how long an idle session keeps the volume. It takes days or hours, such as `30d` or `12h`:

```bash
CMA_SANDBOX_WORKSPACE_KEEP=30d
```

Sessions in a different state need no help: one waiting for your client or a worker to answer a tool call keeps its volume for as long as it waits.